**Q: Do backups count? I'm working out what has to be destroyed after our Claude Enterprise MCP tunnel was compromised, and we deployed our own certificate authority.**

They count, and so does your own certificate authority (CA). Deleting the stored credentials keeps a new install from using the old CA again, so include the CA that you deployed and each backup in what you delete. Work in the install's own cluster context, with its own name and directory. Delete the backups of these credentials when no install uses the CA.

One copy can survive. If your security team needs evidence, put a single copy in encrypted offline storage before you delete anything, and keep that copy.